A junior analyst at a DAO exports a report meant to show the individual transactions behind grouped ledger entries. The file comes back empty, and she asks her manager what she did wrong.

Probably nothing. She ran Rollup Breakdown (`ROLLUP_BREAKDOWN`) in TRES Finance, and the tres-report-advisor skill in the TRES Finance plugin for Claude Code explains that this report matters only for organizations that use rollup rules, which aggregate transactions into combined entries. When an organization does not aggregate, the report is either empty or identical to the Transaction Ledger (`BASIC_RAW_TRANSACTIONS`). Her DAO has no rollup rules, so there are no grouped entries to unpack, and the Transaction Ledger already lists her transactions one by one.